# Briefing: the Pmitz plugin for Claude

**What it is.** Pmitz is a plugin listed in the Claude Marketplace, at claude.com/marketplace/plugins/pmitz. Its listing gives its purpose in one sentence: "Add subscription plans, feature access and usage limits to an application with Pmitz, on your own server or in a sandbox." The page carries an "Add to Claude" link.

**Who makes it.** Terpomo Software is the developer. The Marketplace shows the developer tier as Verified, a label for plugins that come from developers whose identity Anthropic has verified. As the Marketplace defines it, the label concerns who the developer is.

**Where it is filed.** The plugin appears under two categories, Engineering and APIs.

**What comes with it.** Two of the included components are described by where they run or what they connect to. Pmitz Local runs on your computer. Pmitz Sandbox connects to pmitz-mcp.web.app.

**Summary for a team.** A developer who wants an application to offer subscription plans, to control access to features, or to limit usage can do that work with Pmitz through this plugin. The listing allows for two settings, the developer's own server or a sandbox, and Terpomo Software ships one component that runs on the user's machine and another that connects to pmitz-mcp.web.app.